**Giving Claude a goal and checking back later**

Some jobs are best stated once and collected when they are done: files that need organizing, research that needs synthesizing, a document that should come out polished. On the desktop, a person can pass Claude a goal of this kind and come back to the completed work. Anthropic's product for this is Cowork.